Henrik administers a workspace that several engineering teams share. One team asks him two things: where their model requests are processed when they say nothing about location, and whether a single batch job can name a region itself without Henrik changing anything for the other teams.

In the Claude Messages API (`POST /v1/messages`), the optional `inference_geo` body parameter answers both questions. It is a string (or `null`) that specifies the geographic region for inference processing. When a request does not specify it, the workspace's `default_inference_geo` is used. Henrik tells the team that their current requests, which omit the parameter, follow the workspace default. For the batch job, they add `inference_geo` to the body of those requests, next to `model`, `messages` and `max_tokens`. The other teams keep leaving it out and continue to get `default_inference_geo`.